A data engineer exported his Claude Desktop on third-party (3P) data before a laptop swap and dropped the zip file in a shared team folder for convenience. He then remembered pasting a database password into a session and writing an API key into a local MCP server's arguments.

Both secrets are readable in that file, because the export zip isn't encrypted. Sessions, project files, designs, slide decks, memory, scheduled tasks, skills, plugins, and the arguments of local MCP servers are copied as they are, with any passwords or API keys written in them.

Administrators who turn on export and import, through `exportEnabled` and `enabled` under `claudeAiImport`, should give users three rules: import only their own exports, keep the file private, and delete every copy when they no longer need it. The engineer moves the file out of the shared folder and deletes all copies after importing.